Noor, a QA engineer, has a Claude Code background agent working through a large set of failing tests. Partway in, she notices that she forgot to mention one constraint. She hesitates to interrupt, because she assumes the agent would have to begin again from nothing.

Claude Code 2.1.361 (January 6, 2027) changed what follows a stop. For running background agents that the user stops with `x`, Ctrl+X Ctrl+K or a task's Stop button, Claude can resume them instead of starting over, once the user sends another message.

Noor can therefore stop the agent in any of those three ways and then send a message with the missing constraint. The follow-up message is the condition: Claude can resume the stopped agent only after she has sent one.